Halfway through a long SSH session, a bioinformatician wants to know how big a one-line question about a sequencing run is for Claude. Opening an editor and writing a program for a single number seems excessive.

The `ant` command-line tool counts Claude tokens straight from the shell with `ant messages count-tokens`. Two options carry the essentials: `--model` takes the model ID, and `--message` takes the message with its role and content.

```sh
ant messages count-tokens --model claude-opus-5-6 \
  --message '{role: user, content: "Why did lane 3 fail quality control?"}' \
  --transform input_tokens -r
```

The last line selects the `input_tokens` value, which is the count. Give `--model` the same ID that will be used for inference, here `claude-opus-5-6`, because token counts are model-specific. A local tokenizer such as OpenAI's `tiktoken` is no substitute, as its estimates are wrong for Claude.